A `telemetry_destination` object is what the Claude API returns, with HTTP 200, when `POST /v1/organizations/telemetry_destinations` succeeds in registering an OpenTelemetry destination. It has eleven top-level fields: `id`, `created_at`, `delivery_health`, `display_name`, `endpoint_url`, `header_names`, `state`, `traces`, `type`, `updated_at`, and `workspaces`. The `type` field always reads `"telemetry_destination"`, and `id` is the destination's unique identifier in the form `tdst_...`. `display_name` is null when no name was set.